**Who can add the new hire while the founder is away?**

With the founder of a bike-repair booking app offline for two weeks, a new engineer is due to start and needs a seat in the company's Claude Console organization. The tech lead holds the `developer` role and the finance manager holds `billing`, and neither can manage users.

Among the organization roles of a Claude Console organization, only `admin` includes managing users. The `developer` role covers the Playground and API keys, `billing` covers the Playground and billing, `claude_code_user` covers the Playground and Claude Code, and `user` covers the Playground alone.

Someone who stays reachable has to hold `admin`. The founder should weigh how much comes with it: `admin` also carries every permission of the other roles, meaning the Playground, Claude Code, API key management and billing management.